An archived default workspace can break customer linking at the last step: the customer approves, the callback arrives, and the code exchange fails. Leaving the app without a default workspace, or without an operator service account, tends to end the same way. In Linked billing (beta) on Claude Platform, these setup gaps are the usual reasons that the exchange at `auth.claude.com` answers with `unauthorized_client`.